**`{ deny }` and hooks on mods API calls in Claude Code**

`{ deny: 'your reason' }` is what a Claude Code policy mod returns from a hook to block one call without refusing the whole mod that made it. A mod is a plugin that runs code, and most mods API calls can be hooked by name to record or refuse them: the `fs.write` event receives other mods' `$.fs.write` calls. Check who made the call before denying it. This JavaScript example uses `next.origin.plugin` for that:

```javascript
on('fs.write', async ($, e, next) => {
  if (next.origin.plugin === 'reader') return { deny: 'your reason' }
  return next(e)
})
```